**Looking up a plan name in Claude's parsed reply from Ruby**

A script that routes sales leads needs the plan that Claude extracted under a raw JSON schema. The schema spelled the property as the symbol key `plan_interest:`, yet the lookup uses the string `"plan_interest"`, because the parsed reply is keyed by strings. Reaching that hash takes three moves in the Claude Ruby SDK: pick the content block whose `type` is the symbol `:text`, take its `.text`, and run the result through `JSON.parse`.

```ruby
block = response.content.find { it.type == :text }
lead = JSON.parse(block.text)
p lead["plan_interest"]
```